**Where the URL and token go when an MCP server is added mid-conversation**

An MCP connector server's address and authorization token have one home in a Claude Messages API request, even when the server's tools are introduced late in the conversation through the beta `tool_addition` block. Neither value is written into that block, which identifies the server only by name through `mcp_server_name`. The connection details belong in `mcp_servers`, as in this Python SDK argument, whose `name` of `calendar` is the value the block then uses:

```python
mcp_servers=[
    {
        "type": "url",
        "url": "https://mcp.example.com/calendar",
        "name": "calendar",
        "authorization_token": "YOUR_TOKEN",
    },
]
```